**Glossary: the vocabulary of Claude's computer toolset**

**Computer use.** The Claude API capability for working a desktop environment. Claude views screenshots and asks for mouse and keyboard actions.

**Client-side tool.** A tool whose actions run on the developer's side. Computer use belongs to this category, which is why the application has to bring a desktop of its own.

**Sandbox.** The isolated computing environment that computer use requires. A dedicated virtual machine or a container with minimal privileges are typical choices.

**Computer toolset.** The current way to declare computer use in a request. It is generally available (GA), so it needs no beta header. The whole declaration is one item in `tools`, with no `name` field and no display dimensions:

```json
{"type": "computer_toolset_20260801"}
```

**Member tool.** One of the 17 individual tools inside the toolset, such as `screenshot`, `left_click`, `type` or `zoom`. All 17 start out enabled, including `zoom`.

**`configs`.** An optional map on the toolset entry for switching members off. This entry leaves 16 members on and disables `zoom`:

```json
{"type": "computer_toolset_20260801", "configs": {"zoom": {"enabled": false}}}
```

**`tool_use` block.** The unit in which Claude requests an action. With the toolset, the block's `name` is the member being called, so a click arrives as a block named `left_click` and a capture as one named `screenshot`.

**`toolset_name`.** A field on each of those `tool_use` blocks. Its value is `"computer"`, which identifies the call as belonging to the computer toolset.

**Agent loop.** The application code that sends a request, reads Claude's calls, performs them and reports back. Claude often places several computer toolset calls in a single turn, so the loop has to process every `tool_use` block in the response and cannot stop after the first.